100KB is the most that one file can hold in a Claude Managed Agents memory store (public beta), which keeps text across sessions. A developer organizing preferences, standards and project notes should therefore spread them over many small files instead of growing one big document. Every such file is located by its `path` within the store, and the platform calls it a memory, with an ID that starts with `mem_`.